Tomasz translates technical manuals and wants help preparing a bill for a finished job, but he worries that an assistant might email it to the client before he has checked the amount. With the connector for SuperBooks, the bookkeeping product for freelancers and small teams, drafting and sending are separate steps. Claude can draft a new invoice in his SuperBooks account, and the SuperBooks listing in the Claude marketplace says of that draft: "never sent until you say so". The distinction matters because sending an invoice emails it to the customer. Tomasz can ask Claude for the draft, check the amount, and give the instruction to send only when he is satisfied.